Listing an object's keys is the fix when a Claude structured outputs field comes back as an empty object. If the keys aren't known ahead of time, use an array for that field instead. This JSON schema fragment names the keys of an address object:

```json
{
  "type": "object",
  "properties": {
    "city": {"type": "string"},
    "country": {"type": "string"}
  },
  "required": ["city", "country"],
  "additionalProperties": false
}
```